A Claude API request that leaves effort unset runs at a different level depending on which Sonnet model receives it. It gets `high` on Claude Sonnet 5.5 and `medium` on Claude Sonnet 5.6. No API error flags this shift when a developer swaps the model. A given level also doesn't mean the same amount of thinking on both models, so testing several levels on real tasks is the way to choose an effort setting for Claude Sonnet 5.6.